Fatima is rewriting the scheduler that her whole warehouse system depends on. She already uses Opus in Claude Code, and she'd gladly pay more for an independent look before the work is called done.

Claude Code's advisor tool, a second model that Claude consults at key moments, can be the same family as the main model. With an Opus main model and an Opus advisor, a second Opus reviews the first. That suits high-stakes tasks where an independent check matters more than cost.

```
/advisor opus
```

An Opus 5 or later main model needs Opus 5 or later (or Fable) in the role. When Fable is available, a Fable main model with a Fable advisor is the highest-capability pairing; Claude Code doesn't apply an Opus or Sonnet advisor to a Fable main model. The advisor is deprecated and isn't available on Amazon Bedrock, Google Cloud's Agent Platform or Microsoft Foundry.